**MCP local server installs and supply chain attacks**

*Supply chain angle on SEP-1024?*

The benefit is visibility. SEP-1024, the Final Model Context Protocol (MCP) proposal created 2025-07-22, notes that attackers can embed harmful commands in server configurations and spread them through legitimate channels such as repositories, documentation, and social media. It requires MCP clients with one-click local server setup to show a consent dialog containing the full command plus every argument and parameter. That dialog helps against supply chain attacks because the commands used to install a local MCP server become visible to the user before they run. Risks remain, including commands crafted to look legitimate. SEP-1024 is preserved as accepted, and the current MCP specification has the authoritative rules.